**Q: What counts as "ready for production" for the prompts behind a Claude customer support chatbot? I have three drafts and can't choose.**

Let an evaluation decide. Prompts often require testing and optimization before they are production ready, and readiness is determined by evaluating the chatbot's performance through a systematic process. That process should combine quantitative methods (results you measure) with qualitative methods (judgments about the quality of the responses).

Start from the success criteria you defined for the chatbot and build a strong empirical evaluation on them. Run each of your three drafts through it, ideally in a test production setting, since it is hard to know how well a prompt works without deploying it there. The same evaluation then lets you optimize whichever prompt you keep.